**MCP Apps**

MCP Apps are interactive interfaces that appear within Claude's conversational flow. A developer designing the UI of an MCP App should treat it as an extension of the conversation rather than as a separate app that happens to sit alongside it. The job of the app is to help users accomplish meaningful tasks without breaking the flow of their exchange with Claude.